**How do I get my MCP server to show up in Claude?**

Submit it through Anthropic's directory submission form. That form is the way for an MCP server to appear in Claude products, and a listing elsewhere, such as the open MCP Registry, doesn't substitute for it. Anthropic reviews the submission. Once it's approved, you receive a slug that can't change afterward, and after publication your server is a directory connector with a permanent listing URL:

```text
https://claude.ai/directory/connectors/SLUG
```

Users can then find it by browsing or searching, where it appears as a named card with a logo. Every directory entry is also automatically eligible for Suggested Connectors, the feature that lets Claude recommend a connector in chat when it's relevant to the user's task.